**Q: How is Claude supposed to catch an invoice that shows up both in my email and on a vendor statement?**

The ap-processor skill in Anthropic's Small Business plugin, which handles accounts payable, tells Claude to match on vendor plus invoice number before coding anything, that is, before assigning a bill to an account. When two items match, Claude is to flag the pair, name both sources, and let the owner confirm. The skill also sets a firm rule that vendor statements never create entries on their own. Both measures target one failure: an emailed PDF invoice is staged as a bill, its statement line is later staged as a second bill because it has a different reference, and the business pays both.